Building a check of devices, browser and network that runs before a user joins or starts a Zoom meeting or session involves three skills from the partner-built Zoom plugin for Claude. The list opens with `probe-sdk`, continues with either `zoom-meeting-sdk/web` or `zoom-video-sdk/web`, and ends with `zoom-general`. The plugin records this list as the skill chain of its "Probe SDK Preflight Readiness Gate" use case.